Write-only handling and encryption under the customer's key are separate things on Claude Platform. A secret can be impossible to retrieve from an API response and still sit under Anthropic's key rather than a key supplied through customer-managed encryption keys (CMEK). Two kinds of secret fit that description: request header values of an OpenTelemetry destination, and Claude Managed Agents (beta) vault credential values such as client secrets or OAuth tokens.